Routing OAuth through an MCP tunnel (research preview on Claude Platform) is an alternative to allowlisting Anthropic's egress ranges. It addresses the case where your authorization server's source-IP allowlist blocks Anthropic's back end from `/token`, `/register` and the discovery endpoints, which makes OAuth flows fail. Those backend-to-backend calls travel through the tunnel, while the browser-facing `/authorize` endpoint stays on your existing public hostname, which the allowlist already includes.